# Rewriting one desktop-automation request, setting by setting

Consider a Messages API request that fills in forms on a desktop. It works on Claude Opus 5 and equally on Claude Opus 4.8, since both models accept its disabled thinking, its forced tool choice and its older computer use tool. The table shows what each setting becomes on Claude Fable 5.2 (`claude-fable-5-2`).

| Old setting | Replacement |
|---|---|
| `thinking: {type: "disabled"}` | No such field; a lower effort level |
| `tool_choice` of `any` or `tool` | `auto`, an explicit instruction, `strict: true` tools |
| `computer_20251124` | `computer_toolset_20260801` |

**Thinking.** Adaptive thinking is always on for Claude Fable 5.2, so effort becomes the control for token spend. Because `max_tokens` counts thinking plus response text, the old value needs another look. Thinking blocks arrive first, so code that read `content[0].text` should find blocks by their `type`.

**Tool choice.** Claude Fable 5.2 returns a 400 error for forced tool choice. The prompt now tells the model explicitly to call the tool, and strict tool use (`strict: true`) accompanies `auto`. JSON outputs are the alternative route.

**Computer use.** Swapping the tool name is half the job, because the agent loop must also be updated for the toolset. Amazon Bedrock is the single platform where Claude Fable 5.2 does not return a 400 error for `computer_20251124`.

**One variation.** In an organization with customer-managed encryption keys (CMEK), the second row changes. Claude Opus 5 supports structured outputs there and Claude Fable 5.2 does not, so both `strict: true` and `output_config.format` come out of the request. What remains is `auto` and the instruction, and the application's own code validates tool input and model output.